**Validly signed, yet not for this app or this sign-in**

A good signature isn't enough to accept a Sign in with Claude (beta) ID token. The token must also name your client ID as its audience (`aud`), name `https://identity.anthropic.com/users` as its issuer (`iss`), and have an expiry (`exp`) that hasn't passed. Many JWT libraries ignore audience and issuer until you supply the expected values, so supply them. One comparison is yours to write: matching the random value saved at the start of the sign-in against the token's `nonce` claim.